An organization running Claude Code has controls that the plugins a person installs should not alter: classic hooks, managed CLAUDE.md and rules, settings, the MCP allowlist, and the deny rules and permission prompts in force on its machines. A person's mod also should not carry out the model's call until the permission check has allowed it. One built-in plugin enforces both from the outermost position in the hook chain and leaves all other traffic untouched. That plugin is sec-default, the security default for organizations, published under `mods/sec-default` in the anthropics/claude-code GitHub repository.